A platform engineer at a grocery-delivery service has a nightly job that lists workspaces using an `sk-ant-admin...` key. The company is moving to Claude Platform on AWS, and she wonders whether to keep that key or switch to an `org:admin` OAuth token.

Neither credential carries over. On Claude Platform on AWS, Admin API keys and OAuth tokens don't work. Organization-management requests go through Amazon's gateway and are signed with the user's AWS credentials, so the job has to be changed to send its calls that way.

Workspace endpoints are among those that work on the platform, along with customer-managed encryption key (CMEK) external keys, telemetry destinations, and usage and cost analytics. If the job later reads the beta analytics endpoints, the IAM actions `ListAccountUsage` and `ListAccountCost` authorize those calls.